"Making agentic workflows trustworthy and verifiable with a custom DSL" is a Code with Claude session, listed on claude.com among the London "ldn-ext" sessions. Its subject was the system design of an agentic research assistant that was built in an unconventional way. DSL stands for domain-specific language, meaning a programming language made for one kind of job. The session's page on claude.com offers a recording to watch.